A skill, as Anthropic's AI-native SDLC playbook defines it, is a folder containing a `SKILL.md` file. The frontmatter, a block of metadata at the top, says when the skill triggers, and the body says what to do. The playbook gives two ways to deliver it: place it in the repo at `.claude/skills/<name>/` so it ships with the code, or distribute it organization-wide through a plugin. The frontmatter of the playbook's example, `.claude/skills/secure-api-review/SKILL.md`, reads:

```markdown
---
name: secure-api-review
description: Apply the API security standard. Use whenever creating or
  modifying an external-facing endpoint, reviewing API code, or
  generating an OpenAPI spec.
---
```